The Amazon S3 bucket checks and the Cloud Storage bucket checks are the troubleshooting steps for an Enterprise Frontier Safeguards (EFS) setup on Claude Platform that hasn't shown signs of working. A platform that holds the bucket turns to them when its test requests leave no new objects under `slab/` or `safeguards-data/slab/`. Without those objects the setup isn't confirmed, so the platform follows the checks that match its type of bucket.